Days to close the books, or hours from an earnings print to a position, are the kinds of measures a leading investment firm writes down before handing a core process to an AI agent. The record captures how much time the work currently takes the staff who do it, along with how often their results are correct. Anthropic's guide "The AI investment firm" calls this practice "record baselines."